**Q: Checking my understanding of the Zoom plugin's join example for the Video SDK on Linux: the token is a JWT, and a headless bot gets a virtual speaker added to the context?**

Yes on both counts. The example fills a `ZoomVideoSDKSessionContext`, the structure passed to `joinSession`, with six fields: `sessionName`, `userName`, `token` (a JWT), `audioOption.connect`, `audioOption.mute` and `videoOption.localVideoOn`. For a headless setup it also sets `virtualAudioSpeaker`.

```cpp
ZoomVideoSDKSessionContext ctx;
ctx.sessionName = "my-session";
ctx.userName = "Linux Bot";
ctx.token = "jwt-token";
ctx.audioOption.connect = true;
ctx.audioOption.mute = false;
ctx.videoOption.localVideoOn = false;

// For headless: add virtual speaker
ctx.virtualAudioSpeaker = new VirtualSpeaker();
```

With those values, audio is set to connect unmuted and local video is off.